"How AI works" is a one-lesson module in the Claude Academy course AI Fluency for Builders. It explains how large language models like Claude are built, which developments made them possible, and where they predictably fall short. The aim is a working mental model of what generative AI can and can't do reliably, so that builders set realistic expectations for what they choose to build with it.